Who mounts the GitHub repository, manages the sandbox's lifecycle, and puts files in place? In a Claude Managed Agents (beta) cloud environment, Anthropic does. If instead your team does all that, and also hardens the hosts, writes the network policy, and operates the environment key its worker authenticates with, you are running a self-hosted sandbox. Workers on Claude Platform on AWS or Claude Models on Google Cloud (Anthropic managed) authenticate with platform credentials rather than an environment key.